**Decision guide: how should a Claude app eval grade its outputs?**

Every input in an eval of a Claude API application has to end in a score or a pass/fail verdict on what the app produced. Three questions lead to a suitable grading method.

**1. What shape is the output?** The method should fit that shape, and the main distinction is between constrained and open-ended output spaces. A number, a label from a closed set, or structured data is constrained, so a programmatic check such as exact match or schema validation measures the answer itself. Free-form prose is open-ended: it has many valid phrasings, a programmatic check on it is brittle, and a judge suits it better.

**2. What is the cheapest method that really measures the property you care about?** Choose that one. Programmatic checks are deterministic and free, which makes them attractive. Low cost is still no reason to use one where the property calls for judgment. If you want to know whether a summary reads well, a substring match does not tell you.

**3. Does the dataset contain labeled positive and negative cases?** If it does, avoid folding the results into one pass-rate. Classification is best described through the confusion matrix, the tally of correct and incorrect predictions for each class. Report overall accuracy, and beside it give four distinct metrics: precision and recall computed on the positives, specificity computed on the negatives, and the false-positive rate.

A spam filter, for instance, emits a label from a fixed set. It gets a programmatic check under the first two questions and confusion-matrix reporting under the third.